How many calls a client makes, how much input it sends, and how much output the model generates are each capped per minute on the Claude Messages API. Those caps exist for every model class and go by the names RPM (requests), ITPM (input tokens), and OTPM (output tokens). A client that sends only a few very large prompts can still cross ITPM, and the result is a 429 error that says which limit was passed.